**Q: I want to filter our traces down to tool runner loops from the Anthropic SDK and group them by model. Which attributes help, and what if the model changes partway through a loop?**

On the `anthropic.messages.tool_runner` OpenTelemetry span, `gen_ai.operation.name` has the value `invoke_agent`. For grouping, `gen_ai.request.model` gives the model of the loop's first request, so it reflects how the loop began and not a model used in a later request.

A third `string` attribute, `gen_ai.output.type`, tells you about the output format. It is `json` when the requests set the output format to JSON, and the attribute is absent in any other case.